Hana, a portfolio analyst, sees some cells in a client brief filled and others marked as pending, and asks why Claude didn't just try the platform again. The alts-brief skill in Anthropic's Claude for Financial Advisors plugin uses a `PARTIAL` return from a platform read as far as it goes. Filled fields go in as returned. Each unfilled field reads "— pending [source]", naming the platform and the reason the read gives. Claude never re-reads to fill them, because a read stops at `PARTIAL` in only two situations: going on would take a write, which no read in this skill makes, or every call it made returned an error, which a second read would only meet again. A read in which some calls were answered and others errored comes back `OK` instead.